Asking Claude several things about one file does not require downloading or encoding it again for each prompt. A Python program can keep the base64 string in `pdf_data` and repeat it in every entry of one Message Batches API call:

```python
prompts = {
    "my-first-request": "What are the key findings in this document?",
    "my-second-request": "Extract 5 key insights from this document.",
}
client = anthropic.Anthropic()
message_batch = client.messages.batches.create(requests=[
    {"custom_id": name, "params": {
        "model": "claude-opus-5-6",
        "max_tokens": 1024,
        "messages": [{"role": "user", "content": [
            {"type": "document", "source": {
                "type": "base64", "media_type": "application/pdf", "data": pdf_data}},
            {"type": "text", "text": text},
        ]}],
    }}
    for name, text in prompts.items()
])
```

Each entry is told apart by its own `custom_id`.